Claude Enterprise does not use an organization's data to train Claude models by default. This "no model training" default is one of the plan's security and compliance features, together with data retention under the organization's own policy and role-based access. Security details can be reviewed at the Anthropic Trust Center and in the Enterprise Plan Overview.